Two Claude API applications can drop the same old tool results and get different outcomes. One trims its message array before sending, and this registers as an edit to history. The other sends the conversation unchanged and lets context editing or compaction reduce it on the server, which does not register as an edit. The difference arises on Claude models that run the preserved-thinking check, which looks at the conversation as sent; for those models, server-side context editing is the safe clearing route.